A hotel group's developer switched on large fan-out jobs for the agent that analyzes guest reviews and marked the ticket done. A colleague checking the change finds that the agent's instructions say nothing about which requests deserve one.

The work is half finished. With dynamic workflows in Claude Managed Agents (beta), two pieces do separate jobs. The `workflows` setting gives the agent the ability to start a run, which suits work with many pieces. A line in the `system` prompt tells the agent when to use that ability, and workflows should not be turned on without it:

```text
Start a workflow run when asked to analyze hundreds of reviews.
Handle questions about a few reviews yourself.
```

The line should carry a condition, as this one does, because every agent in a run uses tokens. On the `multiagent_20261001` type workflows are enabled by default, so check the prompt there as well.